**Q: I was planning to call join in my Android app, wait for it to return, and then start listening for meeting status. That's what the Zoom plugin's example does too, right?**

No, that timing is too late. In the attendee join flow of the Android Join/Start Pattern, from the partner-built Zoom plugin in Anthropic's knowledge-work-plugins repository, the subscription has to be in place earlier. The step reads: "App subscribes to meeting status callbacks before join call returns." Although it appears as the fourth and last item in the numbered list, after the join step, its wording requires the app to be subscribed to the Meeting SDK's status callbacks while the join call is still outstanding.